An IT administrator at a software reseller gets a ticket from a new sales hire: she wants Claude to work with the company's customer records but does not know who has to do what. The administrator needs to write back with the steps in the right order.

Setup for the Salesforce in Claude plugin is split between the admin and each user:

1. The admin connects Salesforce for the organization.
2. The user adds the plugin from Customize > Plugins.
3. The user signs in with their own Salesforce account.

The organization-level connection comes first, so the administrator completes that step before the new hire adds anything. Her sign-in uses her own Salesforce account. Salesforce in Claude is generally available on Claude Team and Enterprise plans, so the reseller needs one of those two plans.